**Deciding whether to unlock the macOS keychain for Claude Code MCP credentials**

A request to unlock the keychain in Claude Code's MCP stored-credentials error doesn't always call for the unlock command:

```bash
security unlock-keychain ~/Library/Keychains/login.keychain-db
```

Use it, in the shell session where you run Claude Code, in two cases: a `macOS Keychain is not writable` warning suggests `security unlock-keychain`, or your shell lacks a `claude` command. Leave it out if there's no keychain warning, and also if the warning reads `Unlocking the Keychain won't help`, in which case apply that warning's own fix. These warnings come from the report of `claude doctor`, run in that same shell session.